**The AI Companion settings page for Zoom MCP**

The AI Companion page in the Zoom web portal is where an account is prepared for the Zoom MCP (Model Context Protocol) server used by the partner-built Zoom plugin for Claude. It is reached through Admin → Account Management → Account Settings → AI Companion. On that page, the plugin's OAuth setup guide has the user enable Smart Recording first and Meeting Summary second. Both features are switched on, not just one of them.